A background worker that shares one client across many Claude API calls may want a fixed time limit instead of a default that varies. In the Anthropic C# SDK, non-streaming requests get 10 minutes by default, or less depending on `MaxTokens` (values below 20,000 shorten it). To replace that for the whole client, assign a `TimeSpan` from the `System` namespace to the `Timeout` option at construction: `AnthropicClient client = new() { Timeout = TimeSpan.FromSeconds(42) };`.